Whether a market is expanding, consolidating, or mature shapes a founder's thinking on timing and differentiation. Judging this belongs to a research exercise that also covers sizing the market with TAM/SAM/SOM models built on public data, testing the assumptions behind them, and checking if the budget holder and the decision influencer are one person. Anthropic sets out this exercise in "The Founder's Playbook: Building an AI-Native Startup," where the job of pulling figures from industry reports, analyst filings, and market research documents goes to Claude Cowork.